A nightly inventory job for a bike shop catches every exception and logs "something went wrong." The developer wants to tell problems with the uploaded data-processing bundle apart from other failures.

That bundle is a custom Agent Skill, a folder of instructions, scripts and resources that Claude runs through the code execution tool on the Claude API. In the Python SDK, the call goes inside a `try` block that catches `anthropic.BadRequestError`. If the error text contains `"skill"`, the code handles it as Skill-specific. Any other bad request is re-raised rather than swallowed.

```python
client = anthropic.Anthropic()

try:
    response = client.messages.create(
        model="claude-opus-5-6",
        max_tokens=4096,
        container={
            "skills": [
                {
                    "type": "custom",
                    "skill_id": "skill_01AbCdEfGhIjKlMnOpQrStUv",
                    "version": "latest",
                }
            ]
        },
        messages=[{"role": "user", "content": "Process data"}],
        tools=[{"type": "code_execution_20250825", "name": "code_execution"}],
    )
except anthropic.BadRequestError as e:
    if "skill" in str(e):
        print(f"Skill error: {e}")
    else:
        raise
```